**Working with runs of an Actor**

Runs of Actors, the web scraping and automation tools in Apify's marketplace, have their own group of four tools when Apify is added to Claude as a plugin. Going by their names, these cover a run, a list of runs, a run's log and the aborting of a run. In that order, the Apify plugin's tools are `get-actor-run`, `get-actor-run-list`, `get-actor-run-log` and `abort-actor-run`.